The charity auction is over, and the agent that tallied bids each night has nothing left to count. Two volunteers on the fundraising platform disagree: one wants it shut down permanently, and the other thinks it could be edited and reused next spring.

Their choice matters, because the agent runs as a scheduled deployment in Claude Managed Agents (beta, header `managed-agents-2026-04-01`), and the two ways of stopping its cron schedule differ. Archiving is terminal. After this Python call the schedule ends and the deployment can't be modified again:

```python
client.beta.deployments.archive(deployment.id)
```

Pausing is not terminal. `client.beta.deployments.pause(deployment.id)` only suppresses scheduled triggers, and `client.beta.deployments.unpause(deployment.id)` resumes them from the next scheduled occurrence. If the volunteers expect to edit and restart this deployment in spring, they should pause it. If they are finished with it for good, they should archive it.